**You have a 32-byte hex string: where does it go?**

After running `openssl rand -hex 32` to replace the sample server API key of self-hosted Claude Managed Agents, the destination depends on how you deploy. A Docker Compose upgrade involves two `.env` files, old and new, and both need the value. A Kubernetes cluster has a single place, a Secret called `cma-server-keys` (`cma-onprem-server` under the earlier object names), which also contains the encryption key, so only one entry may change. On both platforms, the name to set is `CMA_SERVER__API_KEY`.